A bug ticket at a sailing race analytics company reads: "tactics rationale is blank since the model swap." The service moved from Claude Opus 4.6 (`claude-opus-4-6`) to Claude Opus 4.8 (`claude-opus-4-8`), still sending `thinking: {"type": "adaptive"}`. The `thinking` blocks arrive, but their `thinking` field is empty.

The cause is the default of `display`, the field inside the `thinking` parameter that sets what those blocks return. Claude 4.6 and earlier models default to `"summarized"`, which returns a summary of the thinking. Claude 4.7 and later models, along with Claude Mythos Preview, default to `"omitted"`, which leaves the field empty. The service never set `display`, so it inherited the new default. Asking for the summary restores the rationale:

```json
{
  "model": "claude-opus-4-8",
  "max_tokens": 16000,
  "thinking": {"type": "adaptive", "display": "summarized"},
  "messages": [{"role": "user", "content": "Should we have tacked earlier on leg two?"}]
}
```